**Numbers, charts and narrative: three reviews compared**

The validate-data skill in Anthropic's Data Analyst plugin reviews an analysis before it is shared. Steps four, five and six of its workflow each examine a different layer of the work.

| Layer | Step | Condition | Central concern |
|---|---|---|---|
| Calculations and aggregations | 4 | Spot-checked where possible | Whether the numbers hold up |
| Visualizations | 5 | Applies if the analysis includes charts | Whether the charts could mislead |
| Narrative and conclusions | 6 | No condition stated | Whether the evidence supports the claims |

For calculations, the skill tells Claude to recalculate a few key numbers independently and verify that subtotals sum to totals. Percentages should sum to 100%, or close to it, where that is expected. Year-over-year (YoY) and month-over-month (MoM) comparisons must use the correct base periods, and filters must be applied consistently across all metrics.

The chart review concerns perception. Axes should start at appropriate values, which means zero for bar charts. Scales should be consistent across comparison charts, and titles should accurately describe what is shown. The skill also asks whether a quick reader could be misled, and whether truncated axes, inconsistent intervals or 3D effects distort what the reader perceives.

The narrative review concerns reasoning. It checks that the data shown supports the conclusions, that alternative explanations are acknowledged and that uncertainty is communicated appropriately. It also checks that recommendations follow logically from the findings and that the level of confidence matches the strength of the evidence.